An escape room company splits its puzzle-hint generation into two programs. One submits hundreds of prompts to Claude in the evening, and another picks up the hints the next morning. The developer has to decide what the first program should save for the second.

The value to keep is the batch ID. In the Anthropic Python SDK, submitting to the Message Batches API (asynchronous processing of many Messages API requests) returns a batch object, and its `id` is the argument for the later calls on that job:

```python
batch = client.messages.batches.create(requests=requests)
print(f"Created batch: {batch.id}")

client.messages.batches.retrieve(batch.id)  # check status
client.messages.batches.results(batch.id)   # read outputs after it has ended
client.messages.batches.cancel(batch.id)    # stop it
```

The evening program stores `batch.id`, and the morning program passes it to `retrieve()` and `results()`. Results remain available for 29 days after the batch is created.